**Where can the database password go, and how do I quote it?**

*Self-hosted Claude Managed Agents, `key=value` connection string, password has a quote character in it. What's allowed before I upgrade?*

The password has three permitted places: after the username in a URL, in the `password` key, or in `PGPASSWORD`. Never embed `password=` inside another value.

In a `key=value` string, wrap the password in single quotes when another key comes after `password` or `sslpassword`. Put a backslash before any quote or backslash inside it. For the password `ab'cd`, this fragment shows the quoting:

```text
password='ab\'cd' sslmode=<your mode>
```

These rules hold no matter which release you're upgrading from, and the server starts only if your strings follow them.